**Questions and answers: misplaced and outdated parts of a Claude Code setup**

The answers reflect Anthropic's May 14, 2026 article "How Claude Code works in large codebases".

*Why not keep all instructions in CLAUDE.md?*
That context file loads in every session, whereas skills, which are packaged instructions for specific task types, load on demand when relevant. Anthropic lists the same mistake under both components: reusable expertise lands in CLAUDE.md when it belongs in a skill.

*Should Claude be prompted to repeat a routine step?*
Hooks are scripts triggered by events. Using prompts for things that should run automatically is the confusion Anthropic associates with them.

*Which parts stay available all the time?*
Plugins, language server protocol (LSP) integrations and MCP servers are always available once configured. Teams err by letting good setups stay tribal instead of bundling them into plugins, by assuming that LSP code intelligence is automatic when it is accessed through the plugin layer, and by building MCP connections to external tools and data before the basics are working.

*Are subagents configured like the rest?*
Anthropic classes these separate Claude instances as a delegation capability rather than a configured extension point, and they load when invoked. The typical mistake is running exploration and editing in the same session.

*Can a working hook or skill go stale?*
It can when it was built to offset a limitation in a model's reasoning or in Claude Code's tooling, because it becomes overhead once that limitation is gone. Claude Code's native Perforce mode made redundant a hook that had intercepted file writes to enforce `p4 edit`.

*How often should the setup be checked?*
Anthropic suggests a meaningful review every three to six months, plus one whenever performance feels plateaued after major model releases.